The two people who maintain a recipe-scaling app use a terminal assistant on Claude Fable 5.1 for routine chores. Once in a while an ordinary request is turned down, and they have started rewording anything that mentions security, guessing that the topic is banned.

The response shows what happened: a blocked request returns `stop_reason: "refusal"`. Claude Fable 5.1 runs safety classifiers, and sometimes they block a benign coding request by mistake, which is called a false positive. These mistakes are less frequent than they were with Claude Fable 5 at launch, but they still occur.

The guess about security is wrong, because finding vulnerabilities in source code is permitted. The team should look instead at three situations that raise the odds of a false positive: asking whether a program compiles, working in a lesser-known programming language, and tools that return base64-encoded data into the model's context.